The back-and-forth you had with Claude while building a tracker or form stays out of view for the teammates you invite. What they can see is the page Claude built and the comments on it. That is how sharing works for a Claude artifact: recipients get the artifact and its comments, and the owner's conversation with Claude is left out.